Date pickers need limits, and a developer at a board game publisher has to choose them for an internal page on Claude adoption. Her first version allows any day up to today, and many picks return no data.

For the Claude Enterprise Analytics API, the lower bound is fixed: data is available for dates on or after January 1, 2026. The upper bound moves. The engagement and adoption endpoints (user activity, summaries, projects, skills, connectors) return a per-day snapshot, and a given day is typically available by about 13:00–13:30 UTC the following day. Until then, the newest day is usually 2 days before the current UTC date.

She can set the minimum to January 1, 2026 and exclude today. Because upstream pipelines can run late, the maximum should come from the 400 error for a not-yet-available date, which names the most recent available day.